Because misclassifying an employee is expensive, an offer labelled exempt should be flagged whenever the role description fails to support the exempt duties. Three tests frame the question: a fixed salary paid regardless of hours (salary basis), pay above the applicable federal and state thresholds (salary level), and work that really consists of the exempt duties (duties test). They make up the classification step, Step 2, of the `hiring-review` skill in the employment-legal plugin of Anthropic's claude-for-legal repository.